An amateur-astronomy club's app has two jobs that both involve running commands. Members want brightness readings analyzed and turned into an output file. The maintainer also wants Claude to work through a series of shell steps on the club's own machine, each building on the previous one.

Claude Platform has a different tool for each job. The code execution tool is a server tool: it runs Python and Bash code in a sandboxed container on Anthropic's infrastructure to analyze data and generate files, and the app needs no handler code. It suits the brightness analysis.

The bash tool is a client tool. Anthropic publishes its schema, but the application runs every call and sends back a `tool_result`. It executes shell commands in a persistent session that maintains state, which suits the maintainer's sequence of dependent steps on the club's machine.